**Naming a point on screen in the browser toolset**

A spot seen in a full-viewport screenshot can be named with the same pixel positions, because the browser toolset in the Claude platform's beta Messages API measures points in viewport pixels, in that same frame. The distance from the top edge goes in `y` and the distance from the left edge goes in `x`, and neither may be below 0.

```json
{"type": "coordinate", "x": 0, "y": 0}
```

This object, here set to the top-left corner, is a `BetaBrowserCoordinateTarget`, marked by `type: "coordinate"`.